**My colleague wants to see the Claude Cowork session where I built our quarterly summary. Where's the option to send her the whole thing?**

That option doesn't exist yet. Claude Cowork sessions can't be shared with other people, and this is one of Cowork's current limitations. A session is the task you run with Claude, and it lives with your own Claude account.

What you can share is an individual artifact that you created during the session. If the quarterly summary was produced as an artifact, share that with your colleague. She'll get the artifact, but not the session in which you and Claude worked on it.